Most entries in the CloudTrail log for a craft brewery software vendor's encryption key belong to teammates. A few come from an AWS account that nobody recognizes, and the developer needs to tell whether they are Anthropic's.

The key is a customer-managed key attached to an Enterprise Frontier Safeguards workspace (EFS, in beta on Claude Platform). Every call from outside the team should come from the identity that the setup page for the key's service names. In AWS CloudTrail, that identity has two marks:

- `userIdentity.accountId` is `915198916910`
- `userIdentity.principalId` ends in `:anthropic-cmek`

He checks both fields on each outside call. Anthropic's calls show up once the key takes effect, though not one per request. If an entry comes from a different outside caller, he contacts the vendor's Anthropic account team.